**Error rate as a baseline: enough?** *Claude Fable 5.1, Claude API. I logged failed requests over total requests before fixing our history edits.*

No. A per-request rate overstates the damage, because one stale `thinking` block fails again on every later request that replays it. A preserved-thinking migration measures conversations, and its baseline records three numbers:

- the share of conversations with a break, meaning that an edit to an earlier turn invalidated later thinking;
- the first-break turn, given as a median and a range;
- the replayed-thinking coverage of the slice you measured, meaning how much of that sample sent earlier thinking back.

Coverage matters for reading a clean result. "No changes recommended" applies when the slice replayed thinking on most turns and nothing was dropped.